Signing in to Claude Code from a container, over SSH or inside WSL2 can run into a problem: the browser's callback may be unable to reach localhost. Version 2.1.126 added a way through for that case, in which the user pastes the OAuth code into the terminal. The command that takes the pasted code is `claude auth login`.